A value of 3650 days for all three retention periods, applied before updating and in the configuration that sets those periods, was the way to preserve old sessions through the move to Claude Desktop v6.28899.2, dated 2026-11-19. Without it, a third-party (3P) deployment could permanently lose Cowork tasks and idle chats with their artifacts shortly after the update, even though older versions kept them. The keys whose behavior changed were `chatSessionRetentionDays` and `coworkSessionRetentionDays`.